**Q: Walk me through what happens to a loan file in MVB Bank's Claude setup. What if the form uses different field names than expected?**

Different labels are handled at the first step. According to Anthropic's case study, MVB Bank's document-reading "digital worker," an automation built on Claude, takes a loan file in any digital format and finds the information the process needs, even when the document labels it differently. If the worker's confidence falls below its threshold, a person checks the result before anything moves. Next, a robotic process automation (RPA) worker enters the data into the bank's system. Finally, a person reviews the output. People can therefore step in at two points: on low-confidence readings, and after the data entry.